Organization model restrictions on Claude Enterprise plans (Claude Code v2.1.187 or later) work at two scopes. At the organization level, disabling a model takes it away from members, although the setting for **Auto** can override that in Chat and Cowork. At the role level, admins grant different models to different custom roles. A member holding several roles may use any model that at least one of those roles grants.